**`inferenceCredentialKind` and credential precedence**

`inferenceCredentialKind` settles which credential Claude Desktop on 3P uses with Google Cloud's Agent Platform (formerly Vertex AI) when both `inferenceVertexOAuthClientId` (in-app Google sign-in) and `inferenceVertexCredentialsFile` (the path to a service-account JSON file) are set. If it is left unset, Google sign-in takes precedence, the credentials file is ignored, and the app logs a multi-credential warning. Setting it to `vendor-profile` forces the credentials file. Removing the OAuth client keys has the same effect.